A restaurant owner forwards his monthly report to his accountant, who passes it along to a lender. One line gives labor as roughly a third of revenue, which sounds normal enough that nobody asks where it came from. The payroll data never loaded.

The gotchas file for the report-builder skill in Anthropic's Small Business plugin calls this, a plausible number filled in for a missing one, the most serious failure in the skill. Its bad example is:

```
Labor — approximately 30% of revenue
```

The figure came from nowhere, since the payroll accounts didn't return. The file explains the severity this way: a report is a document that owners act on and forward, and an invented figure that looks reasonable can survive several hands before anyone catches it. Claude is told to mark the line "n/a" with the reason instead.